`allowedChannelPlugins` is a managed setting in Claude Code, added in version 2.1.84 on March 26, 2026. It is intended for team and enterprise admins, and it lets them define an allowlist of channel plugins, meaning the list of channel plugins that are permitted. Its scope is channel plugins specifically.